**Breaking down usage and cost by claude.ai Project from Ruby**

To split usage and cost reports by claude.ai Project or by Project tag, a Ruby application needs the filtering and grouping that arrived on 2026-12-10. Working with Project tags through the Admin API became possible on that date too, and `delivery_health.traces` appeared on beta telemetry destinations. The release that carried all of these additions was version 2.20.0 of the Anthropic Ruby SDK (anthropic-sdk-ruby).